**Cloud sessions that start without a command sandbox**

The hosted container behind Cowork cloud sessions, cloud scheduled tasks and Claude Code on the web comes without a command sandbox. For that reason, the Claude Code release of November 13, 2026, numbered 2.1.325, let all three begin running regardless of a sandbox setting that might be expected to stop them. The setting in question is `sandbox.failIfUnavailable`.